**Free of charge, yet part of the task budget**

A developer who sets a task budget for Claude Sonnet 5.6, or who fills the context window close to capacity, should allow for a short piece of text that the application didn't send. That text counts toward both the budget and the window, although the developer isn't charged for it. It is the note about the model's approximate writing speed that the Claude API appends to the system prompt.